**Linked billing's scope of chargeable usage**

Linked billing lets an app send Claude API requests as its operator service account and charge them to a customer's Claude organization. The feature is in beta under Claude Platform OAuth. What may be charged is limited: only the Claude usage that the customer and the customer's users cause in your product. State this in your product before real customers link, so that they know what they will be billed for.